The **Encryption key** setting on the Claude Console's Data retention page attaches a customer-managed encryption keys (CMEK) key to a workspace on Claude Platform on AWS. It takes three steps:

1. Choose the workspace from the dropdown menu at the top of the page.
2. Under **Encryption key**, pick the key and click **Save**.
3. Select the checkbox confirming you have read the CMEK documentation, then click **Confirm**.

The console then shows **Workspace settings updated.**